An engineer at a hotel group is building an internal tool that labels Claude projects by property. Nothing works: whichever project she tries, the answer is `404`.

The tool calls the project tags endpoints of the Claude Admin API, a beta feature. To separate a bad ID from a broader problem, she lists the organization's tag keys, using the same Admin API key and the same headers. A `404` on that call means the endpoints aren't available to the request, and there are three causes to check:

* The beta header `ce-project-tags-2026-10-09` is missing. It belongs on every request.
* The Admin API key is for a parent organization. The key must come from the organization that holds the projects.
* The organization doesn't have access to project tags.

Here the key came from the group's parent organization, so she switches to one from the organization where the projects live.